**Default Claude Code notifications in Ghostty, Kitty, and iTerm2**

Ghostty, Kitty, and iTerm2 are the three terminals where Claude Code sends a desktop notification by default, provided it detects them. The notification fires when Claude finishes a task or pauses for a permission prompt and you appear to be away. iTerm2 has an extra condition: it shows the notification only after you turn on its alert settings. Apple Terminal is handled separately, with a bell character in some profile configurations. Every terminal outside these four gets nothing from Claude Code by default.